**How do I stop Claude from kicking off my deploy skill by itself in Claude Code?**

Add `disable-model-invocation: true` to the frontmatter of the skill's `SKILL.md`. The default is `false`. With `true`, Claude no longer loads the skill automatically, which suits a workflow that you want to start manually by typing `/deploy`.

```yaml
---
name: deploy
description: Deploy the application to production
disable-model-invocation: true
---
```

Two other effects come with the setting. The skill can't be preloaded into subagents, and it won't run when a session-scoped scheduled task fires with the skill as its prompt. If you planned to schedule the skill that way, this flag blocks it.